**What to decide before repricing swaps in TRES Finance**

Before swap legs are repriced, the user has to say which clearing account (the target ERP account) should net to zero and which transactions are covered: a `timestamp_Gte` / `timestamp_Lte` date range or a list of transaction hashes. Activity tags may be added but are optional, the currency defaults to USD, and the run is either a preview-only dry run or an execute run. No mutation goes ahead without the user's approval. The tres-asc845-swap-reprice-skill in the TRES Finance plugin for Claude Code collects these parameters as its first step.